When a rule file cannot be written during a Claude Code session, the checks center on location. Running `pwd` reveals the current working directory. A missing `.claude/` folder can be made with `mkdir`. If needed, the file can be addressed by its absolute path, `{cwd}/.claude/hookify.{name}.local.md`. Finally, Glob or `ls` confirms that the file now exists. This sequence is the troubleshooting guidance for failed rule file creation in the `/hookify` command of hookify, a plugin in Anthropic's claude-plugins-official repository.